Three details go to the Anthropic account team once a company has linked its projects for Enterprise Frontier Safeguards (EFS), in beta on Claude models on Google Cloud (Google managed). They are the number of every project that will call Claude with EFS, the name of the organization, and whether it will use an encryption key of its own. Project numbers come from `gcloud projects describe PROJECT_ID --format='value(projectNumber)'`. Later, at the team's prompting, the company accepts the EFS terms for customer use. The request is for approval as an EFS platform, a company that serves Claude to end customers.